Mei-Ling's first attempt at a train-status assistant on Claude stuffed every departure from every station into each prompt, just in case one was relevant. She would prefer that Claude state what it needs so that she can fetch only that.

Tool use offers this through structured interaction: Claude knows exactly what information it needs and how to ask the application for it. She sends the rider's question along with instructions on how to get departure data from an external source. Claude analyzes the question, decides that it needs additional information, and asks for specific details, for example departures from the one station the rider named. Her server runs the code that fetches those departures from the rail API, her application returns them, and Claude builds its answer from the question and that data.